**Q: Do I have to write strict JSON, with every key in double quotes, for object-valued flags in `ant`?**

No. The `ant` CLI, Anthropic's shell interface to the Claude API, handles two kinds of request fields. Scalar fields, such as an agent's name, map straight onto a flag. Structured fields accept either strict JSON or a relaxed-YAML syntax in which keys need no quotes.

This call to the beta agents resource uses a scalar flag for the name and relaxed YAML for the model:

```sh
ant beta:agents create \
  --name "Research Agent" \
  --model '{id: claude-opus-5-6}'
```

The strict JSON spelling of the same model value is also valid: `--model '{"id": "claude-opus-5-6"}'`. Relaxed YAML saves typing at a terminal, while JSON is handy when another program already produced the value.